The admin panel of a dog-daycare booking agent has a counter for lookups made by Claude's scripts, and it reads zero, although scripts clearly run. The requests to `claude-opus-5-6` declare `code_execution_20260521`, and the counter compares each response against that same string.

In programmatic tool calling on the Claude API, Claude's code calls the developer's tools from a code execution container, and each `tool_use` block carries a `caller` field describing the origin. For calls from code, `caller.type` is always `"code_execution_20260120"`, even when the request declared the newer tool version. The counter is waiting for a value that response blocks never use. The fix in Python, with `block` as a `tool_use` block parsed from the response JSON:

```python
def is_programmatic(block):
    return block["caller"]["type"] == "code_execution_20260120"
```

Traditional calls show `"direct"` in the same place.